Switching Claude on channel by channel is tedious for the developer at a coworking-space operator that opens a Slack channel for every location. The workspace was connected this morning.

One workspace-level setting covers it. In Anthropic's Terraform provider, an `anthropic_beta_claude_tag_slack_workspace` resource with the following argument turns Claude on in every channel that doesn't set its own value:

```hcl
settings = {
  enabled = true
}
```

Spending needs a look beforehand. Claude Tag has no monthly limit of its own until someone saves one in claude.ai, so check the Claude Tag spend limit before turning Claude on in a newly connected workspace.

The first apply also clears, irreversibly, any stored workspace settings that `settings` omits, so write those that should stay. All of this runs on the Claude Tag API, a beta that only Claude Enterprise organizations can use.